A startup founder keeps one endless Slack thread with Claude and drops everything into it: a pricing memo, a bug, a hiring plan. Her cofounder can't find where one job ends and the next begins.

Claude Tag (Claude in Slack) runs one session per thread, and the session carries the whole conversation into every reply. Each new task should therefore start in a new thread. The fresh session begins with full room for the work. It picks up any configuration changes made since the old thread began. It also keeps each piece of work reviewable on its own, which solves the cofounder's problem.

Her catch-all habit has a hard limit too: a thread that accumulates many tasks eventually grows past what one session can hold. Only follow-ups on the same task should stay in an existing thread.